Requests made on behalf of one end customer may be refused on Amazon Bedrock or on Claude Models on Google Cloud (Google managed) even when the ID they carry is well formed. One possible cause lies with that customer's user profile, the record the ID refers to. Either platform can turn away requests when the profile has an open restriction or ban.